Marta runs a small marketing agency with a dozen client brands, and much of her morning goes to opening one dashboard after another. She would like to ask for things in plain sentences from one place.

Abency is a plugin listed in the Claude marketplace, at claude.com/marketplace/plugins/abency, that addresses this. It connects Claude to a marketing agency, and according to its listing a single connection is enough to manage all of the agency's brands in natural language, without opening any dashboard. The listing is written in Spanish, and its tagline reads "Gestiona todas las marcas de tu agencia desde Claude", which means manage all your agency's brands from Claude. Marta would start from the "Add to Claude" link on the Abency page. One connection would then cover social posts, keyword research and SEO tracking, Google Search Console, and analysis of Google Ads and Meta Ads.